Claude is supposed to stay silent in a bakery franchise's #ovens-maintenance Slack channel, and a script calling the Claude Tag API turned it off there. On Tuesday a shift manager opens claude.ai and tries to switch it on. The developer wants to know which value wins.

That depends on Claude Tag read-only mode, an organization setting that limits manual changes in claude.ai and Slack. With the mode off, the manager's change takes effect, and Claude stays on until the script sets the value again. With the mode on, claude.ai refuses the change and Claude stays off.

To get the second outcome, the developer asks an organization owner to turn on **API / Terraform read-only mode** on the **Advanced** tab of Claude Tag's **Slack** page in claude.ai. The mode refuses most manual changes, not all. The Claude Tag API is in beta for Claude Enterprise organizations only.